To rule out the study intervention entirely, a clinician must document an alternative, definitive etiology; the adverse event is then completely independent of administration and/or shown by evidence to have another cause, and it is graded "Not Related". If instead the timing makes causation improbable while underlying disease or other drugs or chemicals offer plausible explanations, the grade is "Unlikely to be related". Both grades belong to the five-category example relatedness scale in the NIH/FDA protocol template of the clinical-trial-protocol skill, published in Anthropic's anthropics/healthcare GitHub repository.